**Email to a product lead: four numbers behind our Claude cost plan**

Subject: why we are not simply buying the biggest model at high effort

You asked for the evidence behind our plan to cut Claude API spend without losing eval quality. These figures come from measured programs on other workloads, so we will re-measure on our own eval.

**About 7×.** In one measured migration, the frontier tier, which sits above the strongest tier normally included in the search grid, cost roughly seven times the configuration that eventually won.

**1.7×.** Effort is a setting with notches from low to high. In one measured model family, the high notch consumed 1.7× the tokens and scored below the low notch on single-run screens. That difference was within the ~±6 noise band, so the two were tied and the extra tokens bought nothing measurable.

**More than 10×, versus about 2×.** A migration was measured with two prompts. Under the heavily dated, extended one, upgrading the model hardly changed accuracy, and auditing the prompt recovered over ten times the gap. Under the one with only light cruft, the gap was near 2×. Our prompt's age therefore affects how much the cleanup is worth.

**Zero errors.** Old thinking settings can cost money invisibly. One dated budget-tokens shape was refused at the field level by every current Claude model, verified by probe, and had to be rewritten before anything could be compared. The period-correct form that runs everywhere raises no error and inflates the bill, which makes it the more harmful of the two.

The first block of work is the audit of our prompt and request settings. The model and effort search starts after it.